The tres-ledger-link skill in the TRES Finance plugin for Claude Code lists five comma-joined parameters that filter a ledger URL by wallet or counterparty. `internalAccounts` takes numeric database IDs of wallets the organization owns. `tags` takes wallet group IDs, or `no-label` for unlabeled. `thirdPartyAccounts` takes the raw address string of an external account, meaning a sender or receiver identifier on a sub-transaction, which is not necessarily a named contact in the system. `customNameLabelTags` takes contact group IDs, and `addresses` takes raw unidentified address strings.